Grant writers at a nonprofit wait over a minute for each draft section from a tool built on the Claude API, and its developer has a dozen unrelated ideas for speeding it up. An approximate equation for a task's wall-clock time sorts those ideas:

task time = calls × time to first token + output tokens ÷ output speed + everything else

It yields five ways to shorten the task. She can make fewer calls, shorten the time to first token (the delay before a response starts), produce fewer output tokens with thinking included, get faster output in tokens per second, or spend less time outside the model on things like tools, network and queues. She files each idea under one of the five and looks first at the largest term. Because the equation is first-order, each change still has to be measured.